Camera traps in a nature reserve produce about 350 photos per site each week. The conservation group's script chops each set into groups of 100 before sending it to Claude, then stitches the species counts together, and animals that appear in two groups get counted twice.

The number 100 reflects the old media limit, the cap on images or PDF pages in a single Claude API request. On March 13, 2026, Anthropic raised it from 100 to 600 images or PDF pages per request. The higher figure applied when using the 1M token context window, which from that date needed no beta header on Claude Opus 4.6 and Claude Sonnet 4.6.

With one of those models, a 350-photo set fits under the 600 limit in a single request. A site with more than 600 photos still has to be split.